Nadia, a developer at a retailer, rewrote the system prompt of an agent she had defined on the Claude Platform. She then asked Claude a question in her team's Slack channel and was puzzled that it behaved exactly as before.

She changed one product and tested another. Claude in Slack is Claude Tag, and her agent belongs to Claude Managed Agents. The two have no settings in common. An agent defined on the Claude Platform has no effect on Claude's behavior in Slack, and nothing in Claude Tag admin settings configures a Managed Agent.

To change the Slack behavior, Nadia edits **Channel instructions** through the **Configure** link under a Claude reply in the channel, unless an admin has restricted editing to admins. Changes to her agent go through the Managed Agents API.